A data analyst has a habit of launching Claude Code on his laptop with a small script that hands it a notebook tool through the `--mcp-config` flag. One Monday the script stops working: Claude Code quits before showing a prompt and prints this message:

```
You cannot dynamically configure MCP servers when an enterprise MCP config is present
```

His IT team has deployed `managed-mcp.json`, a system-level file that gives administrators exclusive control over Claude Code's MCP servers. On a workstation where Claude Code can read and parse that file, passing servers through `--mcp-config` makes it exit at startup with exactly this error.

To get a session running, he removes the flag from the script. Moving the server into `.mcp.json` or `~/.claude.json` won't help, since servers there don't load under the managed file either. The administrator can add the server to `managed-mcp.json`.